Whether the user is a lawyer matters when compliance is about to be certified, so Claude is told to look up the user's Role first. It finds the Role under `## Who's using this` in `~/.claude/plugins/config/claude-for-legal/regulatory-legal/CLAUDE.md`. The check comes before marking a policy gap resolved or drafting an internal attestation, board report, audit response or regulator response that certifies compliance with a regulatory requirement. This step is the consequential-action gate of gap-surfacer, the gap-tracking skill in the regulatory-legal plugin of Anthropic's claude-for-legal repository on GitHub.